`team_chat:write:reminder` is the granular OAuth scope for creating a reminder message in Zoom Team Chat. Its companions are `team_chat:read:list_reminders`, for the List reminders endpoint, and `team_chat:delete:reminder`, for deleting a reminder for a message. None of the three has an `:admin` variant. They form the Chat Reminder table in `granular-scopes.md`, the file that maps Zoom API endpoints to scopes in the Zoom plugin of Anthropic's `knowledge-work-plugins` repository.